A product manager must pick a language model whose text will go straight to customers, and she worries about stiff, mechanical replies. Maliq Lawrence, Product Manager at the accounting firm Armanino, weighed the same concern, according to Anthropic's case study. He led a formal evaluation of the models available on Amazon Bedrock. Many of the other LLMs (large language models) the firm tested, he said, produced responses "too robotic for our use cases" that would not meet Armanino's expectations for customer-facing workflows. His verdict on Claude was that it "provides a really personalized feel." Her takeaway is one practitioner's finding from a structured comparison of the models offered on Bedrock.